**`schema_enforcement_failed` leaves the request valid**

`schema_enforcement_failed` says that one response missed its structured outputs schema, not that the Claude API request was malformed. Because the request is valid, sending it again can succeed. The Claude SDK doesn't retry at this stop reason, which exists on models later than Claude 5.5, so the resend has to be written in your own code. Server tools might already have run during the first attempt, and the resend can run them again.